**Our egress firewall already permits only approved domains. Do I still need allowlist logic in application code for Claude's browser use tool?**

Yes, the allowlist belongs in two places. Your firewall covers the first: restricting the hosts the browser can reach, enforced at the network layer. The second is your handler for `navigate`, the member tool Claude calls to load a URL. There, check the host against the allowlist again after redirects, since the page that finally loads may sit on a different host from the one Claude requested.

The Claude API won't do either check for you. The browser runs in your environment, and the API doesn't filter the URLs Claude opens.